**Q: With raw HTTP I have to remember which `anthropic-beta` header each beta feature of the Claude API needs. How do I pass that header when using the `ant` command-line tool?**

For subcommands with the `beta:` prefix, you don't pass it yourself. In the Anthropic CLI (`ant`), that prefix automatically sets the right `anthropic-beta` header on the request. Picking the `beta:` subcommand is what does the work, so there is no header value to look up or paste into your shell script. This is one of the CLI's conveniences over `curl`, where you would add the header by hand, along with typed flags for request bodies and automatic pagination of list endpoints.